Picture a support agent that reads a customer's ticket, gets order details, consults your help center through `web_fetch`, and drafts a reply. In Claude Managed Agents (beta), the order lookup costs no network entry when your application is the one running it. Attached resources (files, memory stores, GitHub repositories) cost none either, since they stay available regardless. That leaves the help center, for example `help.example.com`, as the only host to put in the environment's `allowed_hosts`.